Treating data privacy and security as one combined subject, instead of dividing them into separate concerns, is how Anthropic frames its position on data protection. The company says that it approaches the two "holistically", and it offers this as its answer when asked about GDPR or related issues. Someone who wants to know how Anthropic characterizes its GDPR approach will therefore find it stated as a holistic approach to data privacy and security.